The Claude Console refused to let the owner of a knitting-pattern translator delete a tester whose trial had ended. Moments earlier she had typed in a replacement's address and clicked **Add** without saving.

Her translator is a Linked billing app. Linked billing, in beta on the Claude API, lets customers link organizations to an app and pay for requests billed to them. The Console blocks removal of a saved test user while the **Settings** tab has unsaved changes. She should first click **Save changes** to keep the edit, or **Discard** to drop it. Then she removes the address from the **Test users** list and clicks **Remove** when the Console asks. No further **Save changes** click is needed. Removal ends every connection to the app that this person approved.